# Reference: three ways to get a system prompt in the Claude Agent SDK

A system prompt is the set of standing instructions that an agent runs with. In the Claude Agent SDK (formerly the Claude Code SDK), the option is `systemPrompt` in TypeScript and `system_prompt` in Python, where it is an argument of `ClaudeAgentOptions`. From v0.1.0 onward there are three cases.

## Leave the option out

A call such as `query({ prompt: "Hello" })` in TypeScript or `query(prompt="Hello")` in Python gets a minimal system prompt. The default depends on the version: in v0.0.x, the same call received Claude Code's system prompt.

## Request the `claude_code` preset

A preset is a named prompt selected with an object instead of written out as text. Use the `claude_code` preset when you want Claude Code's system prompt, including when you want to restore the v0.0.x behavior after a migration.

```typescript
query({
  prompt: "Hello",
  options: {
    systemPrompt: { type: "preset", preset: "claude_code" }
  }
});
```

```python
query(
    prompt="Hello",
    options=ClaudeAgentOptions(
        system_prompt={"type": "preset", "preset": "claude_code"}
    ),
)
```

## Supply your own text

For a custom prompt, give the same option a plain string.

```typescript
query({
  prompt: "Hello",
  options: {
    systemPrompt: "You are a helpful coding assistant"
  }
});
```

```python
query(
    prompt="Hello",
    options=ClaudeAgentOptions(system_prompt="You are a helpful coding assistant"),
)
```

The shape of the value tells the two explicit cases apart. An object (a dictionary in Python) with `type` set to `"preset"` selects Claude Code's prompt, and a string is taken as your custom prompt.